A custom Claude Cowork plugin is something a team can build when its workflow doesn't exist as a plugin yet. The plugin is a folder, and it can include four kinds of content: skill files (Markdown with instructions), slash commands, subagents for specialized tasks that need their own context and tool permissions, and a manifest listing any MCP servers the plugin depends on.